**Plugging in an MCP server after the conversation is under way**

An assistant discovers, several turns in, that it needs tools from an MCP connector server, and the developer doesn't want to modify `tools`. The Claude Messages API allows this in beta once two headers are present. One is a single `mcp-client` header, which must be accepted on the platform in use: choose `mcp-client-2026-11-21` or `mcp-client-2026-09-15`, and don't send the pair together. The other header is `inline-tools-2026-09-15`.